Scores computed on a partial list of CAD variants mislead when the scorer can't tell the list is partial. That is what would happen to the `trade-study-report` skill in Anthropic's Claude for Manufacturing plugin if it received a variant manifest containing only successes: the explored design space would look smaller than it was, with no sign of the gap. Failed and skipped variants therefore keep their rows, under the instruction "Never drop a failed or skipped row" in the design-space-explore skill.